**Memory tool: the multisession software development pattern**

The multisession software development pattern is a way to use the Claude API's memory tool on software projects that span several agent sessions. The memory tool gives Claude persistent files under `/memories`, and the pattern calls for setting those files up deliberately instead of writing them ad hoc as work goes along. Organized this way, memory acts as a recovery mechanism: every new session picks up from the state that the previous session recorded.